`AADSTS50011` is the Entra error that the OS identity broker on Windows shows in its own sign-in dialog when the broker redirect URI for the local Microsoft 365 connector in Claude Desktop on 3P is not registered. No browser fallback follows, because closing the dialog counts as canceling. Each new attempt ends at the same error until the URI is registered. Setting `microsoftAuthBroker` to `disabled` moves sign-in to the browser, but device-based Conditional Access policies block those tokens unless the browser provides the device identity.